# Troubleshooting: Claude Code scripts that behave differently on 2.1.346

Claude Code 2.1.346, released December 11, 2026, changed the exit status or output of several commands. Match your symptom below.

**`claude -p` exits with status 1 where it used to exit with 0.**
Cause: a skill or custom command could not build its prompt, for example because its shell command failed. With text or JSON output, `claude -p` was changed to report that case as status 1.
Action: fix the skill or command. Earlier versions returned 0 for the same failure.

**`claude` exits with status 126 after an npm 12 install.**
Cause: npm skipped Claude Code's install script.
Action: read the error. Since 2.1.346 it gives the command that fixes the install.

**A script reads `[REDACTED]` instead of a token.**
Cause: `claude mcp get` was changed to hide secret header and environment values, such as `Authorization` tokens.
Action: stop using that command's output as the place your script gets the secret.

**`claude plugin validate --strict` passes on a plugin that used to fail.**
Cause: files in a plugin's `bin/` folder were downgraded from a warning to a note, and `--strict` no longer fails on them.
Action: none is needed for those files.

| Signal | Command | Meaning |
|---|---|---|
| Status 1 | `claude -p` (text or JSON output) | A skill or custom command couldn't build its prompt |
| Status 126 | `claude` | npm 12 skipped the install script |
| `[REDACTED]` | `claude mcp get` | A secret value was hidden |